Two developers split up some work: one will handle diagnosing machine breakdowns, the other the daily report on production. The first suggests that each build a piece now and that they write a small converter between the two later.

The claude-for-manufacturing plugin in anthropics/claude-plugins-official rules out that order of work for Chain 4, its breakdown-to-next-report chain. Chain 4's build note says the `breakdown-diagnosis` skill must emit a downtime record "in exactly the shape `daily-production-report` consumes, with no transformation step in between", and that the schema is to be defined before either skill is built. The schema lives in the contract file `downtime-record.md`. The contract's reason is that `daily-production-report` already reads downtime events from the MES or historian export, so a diagnosed stoppage is a row in that same log. Differing shapes would force the report to reconcile them.